Getting access to self-hosted Claude Managed Agents follows one of two routes, depending on whether an organization you belong to already has it. If one of your Claude Console organizations does, signing in to the Claude Console and switching over to that organization is the route. Otherwise, you ask for access by contacting the Anthropic account team that works with you.